Creating a matter does not make it the active one in Anthropic's ip-legal plugin (claude-for-legal repository). Claude is instructed to leave the active matter alone and ask whether the user wants to run `/ip-legal:matter-workspace switch <slug>`. Ahead of that question, and after the intake, it is to fill in `matter.md` from a template, start `history.md` with one "Opened" entry and add a blank `notes.md`. These steps finish the `new <slug>` subcommand of the matter-workspace skill.